# Migration checklist: moving `claude-fable-5-2` traffic that relies on `fallbacks`

Use this list before rerouting Python SDK requests that currently go to the Claude API with server-side refusal fallbacks, the beta that re-runs a declined request on a second model within one call. A typical starting point looks like this:

```python
response = client.beta.messages.create(
    model="claude-fable-5-2",
    max_tokens=16000,
    betas=["server-side-fallback-2026-07-01"],
    fallbacks=[{"model": "claude-opus-4-8"}],
    messages=[{"role": "user", "content": "..."}],
)
```

1. **Is the destination the Batches API?** Remove `fallbacks` from each request, since batches reject the parameter. Plan on the basis that this parameter provides no refusal fallback for batched work.

2. **Is the destination Amazon Bedrock, Vertex AI or Microsoft Foundry?** The server-side parameter is unavailable on all three. Drop it and register the client-side `BetaRefusalFallbackMiddleware` on the SDK client.

3. **Is the destination Claude Platform on AWS?** Anthropic's docs do not list `fallbacks` for that platform, so take the same route and register `BetaRefusalFallbackMiddleware` on the client.

4. **Is the traffic staying on the Claude API but changing form?** Switching from the array above to the scalar `fallbacks: "default"` requires `server-side-fallback-2026-07-01`. Services that still send `server-side-fallback-2026-06-01` can keep it only while they use the array form.

5. **Were beta strings edited by hand?** Compare them character by character. A mistyped date makes the value an unrecognized `server-side-fallback-*` beta, and the request fails with a 400.

Finish by confirming that every path has a mechanism assigned or is knowingly left without one, because fallbacks are opt-in and a refused request with none simply stops.